**New to this. The Claude API gave me a 403 with `user_profile_billing_not_authorized` and no reason. Where do I start looking?**

Start with your own request. In Claude Platform OAuth linked billing (beta), this code means that no connection (the record tying a customer's Claude organization to one of your user profiles) lets the request bill the profile it names, and the response doesn't say why.

Confirm two things. The request must name the user profile that this customer linked. It must also authenticate either as the operator service account of the app they linked through or with that connection's access token. Another app's service account gets this error if the customer hasn't linked through that app. When the request is at fault, correct it, since a new connection doesn't help.